**Asking Claude about a security and IT asset graph**

Someone who keeps an agentic security and IT asset graph in JupiterOne may want to question it in natural language, and to handle alerts, rules and dashboards the same way. The Claude marketplace lists a connector for this purpose under the name JupiterOne. Its listing covers two activities: asking questions about the graph, and managing the alerts, rules and dashboards.